A slide in a pitch deck for a lease-abstraction startup needs a comparison: what does a batch of a thousand long subleases cost on a larger Claude model versus a smaller one?

Anthropic publishes an estimate for 1,000 sublease agreements of 300,000 characters each, at 108,000 input tokens per agreement.

| | Claude Opus 5.5 | Claude Haiku 5.5 |
| --- | --- | --- |
| Input | $432.00 USD | $54.00 USD |
| Output | $124.00 USD | $7.75 USD |
| Total | $556.00 USD | $61.75 USD |

Two caveats belong on the slide. The Claude Haiku 5.5 column uses long-prompt prices, the higher rates that apply to prompts over 100,000 tokens, because every agreement in the estimate exceeds that length. The real cost might also differ, since output length changes from one document to another and from run to run. For Claude Opus 5.6, the Claude Opus 5.5 column is a guide: prices match, though token counts can differ.